**Exercise: correct four statements about a Claude Messages API request**

The following Python SDK call is a standard Messages API request that generates a Claude response with `claude-opus-5-6`:

```python
import anthropic

message = anthropic.Anthropic().messages.create(
    model="claude-opus-5-6",
    max_tokens=1024,
    messages=[{"role": "user", "content": "Hello, Claude"}],
)
print(message)
```

Each statement below is about how Anthropic lists data handling for the Messages API. Decide what is wrong with each one before reading the solutions.

1. "The Messages API qualifies for zero data retention on any model without conditions."
2. "Calls that generate responses fall outside zero data retention eligibility."
3. "The HIPAA status of the Messages API comes with a list of notes."
4. "The eligibility statuses name no particular endpoint."

**Solutions**

1. The statement omits an exception. Zero data retention (ZDR) eligibility exists for the Messages API, but Covered Models are subject to restrictions. A correct version is: "The Messages API is eligible for ZDR, with restrictions for Covered Models."

2. This is backwards. Standard API calls for generating Claude responses, the kind shown in the code, are precisely what the ZDR eligibility describes.

3. No notes are attached. For HIPAA readiness the Messages API is marked "Eligible", and its details entry is empty. The remark about Covered Models sits with the ZDR status.

4. One endpoint is named. `/v1/messages` is the applicable endpoint for the ZDR status, with its Covered Models restrictions, and for the HIPAA status alike.